**Code review: two image prompts for Claude (Messages API, Python SDK)**

A teammate submitted two drafts for `claude-opus-5-5`. The review compares them with the patterns in the Claude Cookbook vision notebook of May 8, 2024. Both use these helpers:

```python
import base64

def img(path):
    with open(path, "rb") as f:
        data = base64.b64encode(f.read()).decode("utf-8")
    return {"type": "image", "source": {"type": "base64", "media_type": "image/png", "data": data}}

def txt(s):
    return {"type": "text", "text": s}
```

**Draft A, meant as few-shot prompting for a speedometer**

```python
message_list = [{"role": "user", "content": [
    img("70.png"), img("100.png"), img("140.png"), txt("What speed am I going?")]}]
```

*Comment:* Several images in one `user` message are fine, because Claude reasons over multiple images at once. This draft, however, supplies no answers, so it contains no solved examples. Give each sample image its own `user` turn with the question, follow it with an `assistant` turn holding the correct answer as a text block, and end on a `user` turn with the real image and the same question.

**Draft B, identifying pants from references**

```python
message_list = [{"role": "user", "content": [
    img("target.png"), img("wrinkle.png"), img("officer.png"), img("chinos.png"),
    txt("Which pant is this?")]}]
```

*Comment:* A single message is right for this job, but the references are unnamed. Move the target to the end and label the others in sequence: "These pants are (in order) WRINKLE-RESISTANT DRESS PANT, ITALIAN MELTON OFFICER PANT, SLIM RAPID MOVEMENT CHINO. What pant is shown in the last image?" With that wording, the notebook's recorded answer matched its last image to the Italian Melton Officer pants.

**Sending either draft**

```python
from anthropic import Anthropic

client = Anthropic()
MODEL_NAME = "claude-opus-5-5"
response = client.messages.create(model=MODEL_NAME, max_tokens=2048, messages=message_list)
```

The same call serves both, since `message_list` holds all the image and text blocks.